**I'm writing a parser for the Claude Tag List Slack Channels response. What does the top level look like, and how do I know I've reached the end?**

A successful response from `GET /v1/organizations/claude_tag/slack_channels` (Claude API, beta Claude Tag organization API) has two top-level fields. The first is `data`, an array of `BetaClaudeTagSlackChannel` objects for the current page, with the newest channels first. The second is `next_page`, whose type is string or null. A string is the cursor for the following page, which you pass back as the `page` query parameter. Null means this is the last page, so make your parser accept null there and use it as the signal to stop.